# Code Review: A Tunnel Cleanup Script

A pull request adds a shell command for archiving MCP tunnels with the Archive Tunnel endpoint of the Claude API:

```bash
curl https://api.anthropic.com/v1/tunnels/$TUNNEL_ID/archive \
    -X POST \
    -H 'Content-Length: 0' \
    -H 'anthropic-version: 2026-10-21' \
    -H "Authorization: Bearer $ANTHROPIC_API_KEY"
```

**Blocking: the beta header is missing.** Archive Tunnel is part of the Tunnels API, a research preview whose requests require `anthropic-beta: mcp-tunnels-2026-06-22`. The corrected command is:

```bash
curl https://api.anthropic.com/v1/tunnels/$TUNNEL_ID/archive \
    -X POST \
    -H 'Content-Length: 0' \
    -H 'anthropic-version: 2026-10-21' \
    -H 'anthropic-beta: mcp-tunnels-2026-06-22' \
    -H "Authorization: Bearer $ANTHROPIC_API_KEY"
```

**Fine as written: the empty body.** The call is a POST with nothing to send, and `Content-Length: 0` states that. The tunnel is identified by the URL.

**Question: where does `TUNNEL_ID` come from?** This variable fills `tunnel_id`, the only path parameter. It must be the tunnel's ID string, in the form `tnl_...`, rather than a display name or domain. Because archival is irreversible, please show how the value is checked before the request goes out.

**Note on the other headers.** `anthropic-version` is an optional string header on this endpoint, and keeping `2026-10-21` is fine. The endpoint also accepts `anthropic-workspace-id`, another optional string, which this script does not send.

**Verdict:** add the `anthropic-beta` line, explain the ID check, and the change can be approved.